Fundraise Up for Donors, a plugin in the Claude marketplace, accepts two kinds of starting request: the user can name an organization or describe a cause. According to its listing, the AI assistant then finds the nonprofit, lists that nonprofit's active campaigns, and initiates a donation. The donation goes through the nonprofit's own Fundraise Up checkout.